**Sorting Claude API tools by their effect on the prompt cache**

Prompt caching lets a Claude API request reuse a prefix that was processed earlier. The prefix is layered in the order `tools`, `system`, `messages`, and a change at one layer invalidates that layer and every layer after it. Tools can be sorted by which layer they disturb, if any.

*Tools that reach the system layer.* Web search and web fetch behave alike. Turning either one on, or turning it off, invalidates two caches at once: system and messages.

*Tools that reach the messages layer.* With computer use and browser use, whether screenshots are present affects the messages cache. That is one layer later than the web tools reach, so a web tool toggle invalidates more of the prefix than a change in screenshot presence does.

*A tool with separate state.* Code execution has a container, and the state of that container is independent of the prompt cache. A cache hit or miss is therefore no indicator of what the container holds. Code execution is a server tool, as are web search and web fetch. When a request has at least one `cache_control` marker, the API automatically places a breakpoint on a server tool's result before the next iteration of the agentic loop, always with the default 5-minute TTL.

*Tools with nothing special to manage.* The memory tool is a standard client tool and has no special caching interaction, so it calls for no extra handling. The general rule still covers it: modifying tool definitions invalidates the entire cache, meaning tools, system and messages.